Grace, a compliance coordinator, sees a draft saying her company has 45 days to answer a California consumer, with a short bracketed label beside the citation. She asks whether that label means she can skip checking it.

It does not. In Anthropic's privacy-legal plugin (claude-for-legal repository), the dsar-response skill gives the 45-day CCPA response window under § 1798.130(a)(2), as a concept, as an example of a `[settled]` citation. That tag is one of three tiers for citations that come from model knowledge, and it marks stable, well-known statutory and regulatory references unlikely to have changed. The skill still says to verify them before filing, at lower priority than citations tagged `[verify]` or `[verify-pinpoint]`. Grace keeps the deadline on the attorney's checklist, below the riskier items.